`configs` on the `agent_toolset_20260401` entry turns individual built-in tools off for a Claude Managed Agents (beta) agent. That entry can share the `tools` array with custom tools that wrap a Model Context Protocol (MCP) server, one `custom` entry per MCP tool. Below, in Python, `custom_entries` is a list of those declarations, each of which should carry a `permission_policy`.

```python
agent = await client.beta.agents.create(
    name="Internal tools agent",
    model="claude-opus-5-6",
    tools=[
        {
            "type": "agent_toolset_20260401",
            "configs": [
                {"name": "web_search", "enabled": False},
                {"name": "web_fetch", "enabled": False},
            ],
        },
        *custom_entries,
    ],
)
```